Manatal's plugin for Claude creates more than candidates and jobs. Four further creation tools appear in its Claude marketplace listing: `create_employer`, `create_organization`, `create_position` and `create_school`, which create employer, organization, position and school records. The plugin also includes `list_industries`, a tool for listing industries.